While setting up request screening for a chain of climbing gyms, a developer finds a log entry with no user ID, no teams, and no app label. She suspects her parser dropped the fields.

The entry is most likely a connection test. With Inference hooks, available only to Claude Enterprise organizations, an administrator tests the AI security server (the HTTPS service that returns allow or deny verdicts) using **Test connection**. That request has `source.application` set to `config-test` and a null `actor.id`. Because the ID is null, `actor.groups` is null or absent, and `source.client` can be `null` or absent as well. Automatic circuit-breaker recovery checks use `config-test` too, so the value doesn't always mean that an administrator ran a test.

This Python labels such entries in the log:

```python
is_check = frame["source"].get("application") == "config-test"
```

The field is advisory metadata, so a security-critical decision shouldn't rest on it alone.